One agent writes product descriptions for a second-hand camera shop. For a single batch of antique lenses the owner wants different instructions, and the developer's workaround is to clone the whole agent. Claude Managed Agents handles this in the `agent` field of `client.beta.sessions.create`, which accepts three forms in the TypeScript SDK.

The first is a bare ID, and the second is an object that also names the version:

```typescript
agent: agent.id
agent: { type: "agent", id: agent.id, version: agent.version }
```

The third is the `agent_with_overrides` form. The `model`, `system` and `tools` settings live on the agent object, and this form overrides them for that one session only. It fits the lens batch, since the special instructions apply to one session while the shop's other sessions use the agent's own configuration. All three forms need an agent that already exists. Take the exact fields of `agent_with_overrides` from the Managed Agents docs instead of guessing them.